Two engineers on a TypeScript car-rental app disagree about how to describe their vehicle-search function to Claude. One wants a validation library, and the other wants to avoid adding a dependency.

The Anthropic TypeScript SDK supports both positions for its beta tool runner, the helper that executes tools when Claude calls them. `betaZodTool()` creates type-safe tool definitions with Zod validation. It is the recommended approach and requires Zod 3.25.0 or higher. `betaTool()` creates type-safe definitions from JSON Schema with no Zod involved.

The trade-off is runtime checking. With `betaTool()`, the input Claude generates is not validated at runtime, so any needed checks belong inside the tool's `run` function. If the pair accepts Zod 3.25.0 or later, `betaZodTool()` is the recommended pick. Tools of either kind are passed in the `tools` array of `client.beta.messages.toolRunner`.